A reader who opens the earnings preview meets the cover and thesis first, then turns to a second page of consensus estimates, themes and news. Charts and tables follow on pages 3-5 as sequentially numbered figures, introduced by the heading "Financial & Competitive Analysis". Last comes the "Appendix: Data Sources & Calculations". This running order is set by `report-template.md`, the HTML template of the earnings-preview-beta skill in S&P Global's partner-built plugin.